# Engineering convention: enrollment links in our polyglot AWS services

**Scope.** This convention covers every service of ours that runs against Claude Platform on AWS and creates enrollment links. Such a link opens Anthropic's Verification Portal, where an end customer links their user profile (our identifier for their traffic) to their Anthropic organization.

**Rule 1: use the AWS endpoint.** Call `POST /v1/user_profiles/{id}/enrollment_url` with no body and the header `anthropic-beta: user-profiles-2026-08-18`, in place of the standard `action_urls` endpoint. Read `url` and `expires_at` from the response.

**Rule 2: copy the beta-namespace name exactly.** Casing and verbs differ by language.

| Service language | Call |
|---|---|
| Go | `client.Beta.UserProfiles.NewEnrollmentURL()` |
| TypeScript | `client.beta.userProfiles.createEnrollmentURL()` |
| PHP | `$client->beta->userProfiles->createEnrollmentURL()` |
| Java | `client.beta().userProfiles().createEnrollmentUrl()` |
| C# | `client.Beta.UserProfiles.CreateEnrollmentUrl()` |
| Rust | `client.beta().user_profiles().create_enrollment_url()` |
| Shell (CLI) | `ant beta:user-profiles create-enrollment-url` |

Go alone uses `New`. Go, TypeScript and PHP end in `URL`, while Java and C# end in `Url`.

**Rule 3: deliver to one recipient.** Until it expires, the link works for anyone who has it. Give it only to the end customer it was made for, and direct it to an admin or owner of their Anthropic organization, because only those roles can link a user profile.

**Rule 4: don't treat "Admin access needed" as a defect in the call.** The portal shows that message to a person who isn't an admin or owner of the selected organization. They can switch to an organization where they have that role. Failing that, tell the customer that an admin or owner of their Anthropic organization has to open the link.